**Porting note: starting the Claude tool runner from six SDK languages**

A team that runs services in several languages can use the tool runner, a beta feature of the Claude SDKs, from each of them. The runner replaces the hand-written agentic loop, in which code calls the Claude API, inspects `stop_reason`, executes tools, appends their results and repeats. The developer supplies tools as functions, passes the list in, and reads the final message after the loop completes.

The entry point is spelled differently in each language:

| SDK | Call |
|---|---|
| Python | `client.beta.messages.tool_runner()` |
| TypeScript | `client.beta.messages.toolRunner()` |
| Java | `client.beta().messages().toolRunner()` |
| PHP | `$client->beta->messages->toolRunner()` |
| C# | `client.Beta.Messages.ToolRunner()` |
| Go | `client.Beta.Messages.NewToolRunner()` |

Two spellings are easy to get wrong. Go adds a `New` prefix that C# lacks, and Java reaches `beta` and `messages` through method calls with parentheses.

In Python, a function becomes a runnable tool through the `@beta_tool` decorator, which builds the input schema from the signature:

```python
import json
from anthropic import beta_tool

@beta_tool
def create_calendar_event(
    title: str, start: str, end: str, attendees: list[str] | None = None
) -> str:
    """Create a calendar event with attendees."""
    if attendees and len(attendees) > 10:
        raise ValueError("Too many attendees (max 10)")
    return json.dumps({"event_id": "evt_123", "status": "created", "title": title})
```

The function raises its `ValueError` without catching it. That is correct under the tool runner, which takes care of error wrapping internally, together with result formatting and conversation management.